Kwame freelances on a Claude subscription, and he also contracts for an Enterprise organization that pays through AWS Marketplace. In both setups Claude Code checks its plans with a second, stronger model. He is scheduling January work and needs to know how long that lasts.

The feature is the Claude Code advisor, which is deprecated. For Claude subscriptions and Anthropic Console accounts, it turns off on January 5, 2027 UTC. The exception is Enterprise organizations billed through AWS Marketplace, where it turns off on January 20, 2027 UTC.

Kwame's own subscription loses the advisor on January 5, and his client's organization loses it on January 20. Anthropic recommends choosing a single strong model with `/model` instead. To keep the advisor afterward, he can set `CLAUDE_CODE_ENABLE_DEPRECATED_ADVISOR` to `1` and restart Claude Code, which requires v2.1.353 or later.